**Q: Big file, and I only want part of it. How does line selection work for the Managed Agents `read` tool?**

Pass `view_range`. For the `read` tool of the `agent_toolset_20260401` toolset in Anthropic's beta Managed Agents API, this optional input is an array of exactly two numbers, `[start_line, end_line]`. The range is 1-indexed, so the first line is 1, and inclusive, so both endpoints are returned. This input reads lines 10 through 20:

```json
{"file_path": "notes.txt", "view_range": [10, 20]}
```

An `end_line` of 0 or a negative number means "to end of file", so `[10, 0]` reads from line 10 onward. When `view_range` is omitted, the entire file is returned.